**No `cli_api_auto_mode_server_check` line after a test**

`cli_api_auto_mode_server_check` is the event that Claude Desktop's diagnostic report uses for the model provider's Auto mode review on an LLM gateway. When a test leaves no such line, the session recorded nothing about the review. Check that the session ran in **Auto** mode, then update Claude Desktop. Two other situations call for outside help: a line whose state or reason isn't documented, and documented steps that don't help. In those cases, share the report with your Anthropic representative.